In CI, the masked prompt that `claude mcp add --client-secret` shows for an OAuth client secret gets in the way. Claude Code lets you skip it by providing the secret through the environment while adding the Model Context Protocol (MCP) server. Later sign-ins use the stored secret and ignore the environment value. The variable to set is `MCP_CLIENT_SECRET`:

```bash
MCP_CLIENT_SECRET=your-secret claude mcp add --transport http --client-id your-client-id --client-secret --callback-port 8080 my-server https://mcp.example.com/mcp
```